Models with preserved thinking number nine: Claude Fable 5.2, Claude Mythos 5.2, Claude Fable 5.1, Claude Mythos 5.1, Claude Opus 5.6, Claude Opus 5.5, Claude Sonnet 5.6, Claude Sonnet 5.5, and Claude Haiku 5.5. On them, the feature determines whether a thinking block that you send back from an earlier turn is usable. Check your platform as well, since some cloud platforms list only a subset of the nine.